If you host your own Agent Proxy and want runners in a Claude Code self-hosted environment (public beta; Team and Enterprise) to use it, give each runner the proxy's address as an `https://` URL with no user name or password in it. Nothing is configured until you do. A runner set up this way can't also use `--proxy-authorization-command` or `--proxy-authorization-file`. The address goes in the `SELF_HOSTED_RUNNER_AGENT_PROXY_URL` variable or in the flag `--agent-proxy-url`:

```bash
claude self-hosted-runner --environment-secret-file <path> --agent-proxy-url <url>
```